Comprehensive network diagnostics with the Zoom Probe SDK bring one extra item to check during preflight. A developer should verify how the integration handles the optional override of the JS and WASM URLs. This instruction appears in the "Confirm Required Inputs" step of the Probe SDK 5-Minute Preflight Runbook, which ships with the partner-built Zoom plugin in Anthropic's knowledge-work-plugins GitHub repository and calls the item the "optional JS/WASM URL override strategy".